# Pull request: fail fast on web requests, stay patient on the nightly report

**Summary.** Our PHP app calls the Claude API through the Anthropic PHP SDK with its defaults: non-streaming requests time out after 10 minutes, and a failing request gets up to three attempts (one try plus two retries). Web visitors should not wait that long, but the nightly report can.

**Change 1: client-wide defaults.** Options built with `Anthropic\RequestOptions::with(...)` and given to `new Client(...)` as `requestOptions:` apply to all requests.

```php
use Anthropic\Core\Exceptions\APIConnectionException;
use Anthropic\Core\Exceptions\APIException;
use Anthropic\Messages\Model;
use Anthropic\RequestOptions;

$client = new Client(requestOptions: RequestOptions::with(timeout: 20, maxRetries: 0));
```

Here `timeout` is 20 seconds, and `maxRetries: 0` switches automatic retries off.

**Change 2: per-request settings for the report.** The same named argument on a method call configures only that call.

```php
try {
    $result = $client->messages->create(
        maxTokens: 1024,
        messages: [['role' => 'user', 'content' => 'Summarize today\'s orders.']],
        model: Model::CLAUDE_OPUS_5_6,
        requestOptions: RequestOptions::with(timeout: 60, maxRetries: 5),
    );
} catch (APIConnectionException $e) {
    error_log($e->getPrevious()?->getMessage() ?? 'no underlying exception');
} catch (APIException $e) {
    error_log($e->getMessage());
}
```

**Change 3: logging.** Connection failures and 4xx or 5xx responses both surface as subclasses of `APIException`. For a connection that failed or timed out, `getPrevious()` exposes the underlying exception. It can return `null`, which is why the code uses `?->`.

**Out of scope.** Streams have a separate limit, `streamIdleTimeout`, also in seconds. It stays at its default, under which a started stream fails after 5 minutes without data.